**Seeing which instruction files Claude actually picked up**

Lena leads a monorepo with guidance files scattered across many folders. When Claude Code ignores a convention, she can't tell whether the relevant file was ever read, and she has resorted to asking Claude to recite its rules.

The `InstructionsLoaded` hook event gives a direct record. A hook is a handler that Claude Code runs automatically, and this event fires whenever a `CLAUDE.md` or `.claude/rules/*.md` file is loaded into context. It fires at session start for eagerly loaded files. It fires again later for lazy loads, for example when Claude accesses a subdirectory containing a nested `CLAUDE.md`, or when conditional rules with `paths:` frontmatter match.

Some of Lena's packages use `AGENTS.md`. On Claude Code v2.1.346 or later, the event also fires when Claude reads `AGENTS.md` directly.